An engineering lead at a game studio, Hana, has reviewed an add-on for Claude Code and wants every programmer to use that version. Her worry is a lookalike: someone publishes an add-on under the same name elsewhere, and its automation runs instead.

Claude Code handles this when managed settings set `allowManagedHooksOnly` to `true` and force-enable the plugin through `enabledPlugins`. The match uses the full `plugin@marketplace` ID, both the plugin's name and the marketplace it comes from. A plugin with an identical name from a different marketplace stays blocked. Hana can therefore publish vetted hooks in the studio's own marketplace, force-enable them, and have everything else blocked.

```json
{
  "allowManagedHooksOnly": true
}
```

Mods, which are plugins whose code registers hooks, face one more test. A mod in a force-enabled plugin loads only when it counts as the organization's mod.